`.putAdditionalProperty("additionalProperties", JsonValue.from(false))` is the Claude Java SDK line that sets the JSON Schema keyword `additionalProperties` to `false`, which every object in a raw schema for structured outputs needs. Structured outputs make Claude answer in JSON that follows the schema. The method `putAdditionalProperty()` belongs to `JsonOutputFormat.Schema.builder()` and is general: it also adds `type`, `properties`, `required` or any other keyword, each value wrapped in `JsonValue.from(...)`.

```java
JsonOutputFormat.Schema schema = JsonOutputFormat.Schema.builder()
    .putAdditionalProperty("type", JsonValue.from("object"))
    .putAdditionalProperty("properties", JsonValue.from(Map.of("name", Map.of("type", "string"))))
    .putAdditionalProperty("required", JsonValue.from(List.of("name")))
    .putAdditionalProperty("additionalProperties", JsonValue.from(false))
    .build();
```